**Four planning assumptions about Claude models, corrected**

*"A million tokens is about 750,000 words."* That estimate fits models that came before Claude Opus 4.7. The tokenizer introduced with Claude Opus 4.7, which is the current one, puts roughly 555k words or 2.5M Unicode characters in 1M tokens. A 700k-word archive is under the old estimate and over the new one.

*"A bigger window requires a pricier model."* Claude Fable 5.2, Claude Sonnet 5.6 and Claude Haiku 5.5 each have a 1M context window and 128K max output. They differ elsewhere. Fable 5.2 costs $8 input and $40 output per million tokens, with adaptive thinking always on, `high` default effort and a Jun 2026 knowledge cutoff. Sonnet 5.6 costs $2 / $10, with adaptive thinking always on, `medium` effort and an Oct 2026 cutoff. Haiku 5.5 starts from $0.10 / $0.50, with adaptive thinking, `medium` effort and a Jun 2026 cutoff. Adaptive thinking lets the model decide how much to think, steered by effort.

*"Prompt caching reads always cost a tenth of input."* The 10% rate applies to Claude Opus 5 and other models outside two cheaper groups. Claude Opus 5.6, Opus 5.5, Sonnet 5.6 and Sonnet 5.5 charge 5% of base input. Claude Fable 5.2, Mythos 5.2, Fable 5.1 and Mythos 5.1 charge 2.5%. A read on Fable 5.2 therefore works out to $0.20 per million tokens, less than the $0.50 on Claude Opus 5, despite the higher input price.

*"Claude Opus 5 shuts down on July 24, 2027."* The commitment is that this legacy model will be retired not sooner than that date. It marks the earliest possible retirement.